Anthropic's sales plugin, in the knowledge-work-plugins GitHub repository, does not require connectors, the links to tools such as a CRM, email, calendar, chat or call recorder. Its README states that every skill works without any of them, using uploaded files or other input instead. When nothing is connected, a skill says plainly what it used and what it could not see.